# Worked example: from idea to publication with the Voiceflow plugin for Claude

This example follows one hypothetical project and identifies which skill of the Voiceflow plugin covers each stage. The plugin is listed in the Claude plugin marketplace on claude.com, and its skills are named components that each cover one kind of task.

**Stage 1: Connect.** A developer starts by connecting Claude to Voiceflow. The plugin's listing puts this first, followed by building and improving agents with shared product guidance.

**Stage 2: Describe and build.** The developer explains that an existing agent needs a new playbook. That description satisfies the condition for voiceflow-build, which is meant for use once the user has said what they want. The skill builds or extends agents and playbooks, chooses the right architecture, and connects routing and tools.

**Stage 3: Test.** Next, the developer wants to know whether the extended agent is good enough. The voiceflow-evaluations skill defines quality criteria and creates or runs Voiceflow saved tests and evaluations. It is also for interpreting the results, which the listing says should be done "without overstating coverage."

**Stage 4: Compare, merge and publish.** The remaining work belongs to voiceflow-environments, which resolves environment aliases and drafts, clones environments and compares changes. Merging and publishing come with a rule: the skill directs Claude to take either step only after the user confirms each action. If the developer wants both a merge and a publish, each of the two needs its own confirmation.